Deny rules that block a migration's expensive commands are verified before a rule stress test fans out. When they are present in `.claude/settings.json`, work continues without comment. An absent file halts the run until the user installs `templates/settings.json` or an explicit waiver goes into the deviation log. A file with no deny rules, or one the user may not have approved, triggers a question. Claude never installs the file and never overwrites it. These instructions come from the stress-test prompt, `prompts/03-stress-test.md`, of Anthropic's Claude Code Migration Kit.